Which log entries say what was edited, and which say only that something happened? A developer at a bike-share company asks this while building a "what changed" column for Claude's Slack setup.

Three Claude Tag Activity Feed events carry an `updated_fields` list:

| Event | Covers |
| --- | --- |
| `ccr_agent_updated` | A Slack channel's or workspace's settings |
| `ccr_agent_proxy_profile_updated` | A Bundle's instructions, repositories, or plugins |
| `ccr_agent_proxy_credential_updated` | A credential's name, hosts, or `auth` |

The column can be filled from those lists, translating the feed's own names for each event. One exception needs handling: the credential event's list is empty if the organization uses a customer-managed encryption key or couldn't be checked for one, so an empty list there doesn't show that nothing changed. The Claude Tag API is in beta and available to Claude Enterprise organizations only.